**Would getting access to Mythos 5.2 buy us more room for input or output than Fable 5.2 gives? I figured the gated one must be bigger.**

It would not. Claude Mythos 5.2 (`claude-mythos-5-2`) has the same limits as Claude Fable 5.2: a 1M-token context window and a max output of 128K tokens. What differs in their status is who may call them, since Claude Mythos 5.2 is for verified organizations only.

Claude Fable 5.2 is Active without that condition, and its alias is `claude-fable-5-2`. You can look up its live limits over raw HTTP with the Models API:

```bash
curl https://api.anthropic.com/v1/models/claude-fable-5-2 \
  -H "x-api-key: $ANTHROPIC_API_KEY" \
  -H "anthropic-version: 2026-10-21"
```